Two setups are open to an IT analyst at a laboratory group, one where the contract reader reaches its engine through a shell and one where it uses typed tools. He asks which is safer. The README of the contracts skill in Anthropic's Claude for Healthcare plugin calls the shell version, `documents-reader-cli`, knowingly the weaker path. That agent needs a shell, so it gets `Bash(node:*)`. The scoping means a `curl` or `rm` in a poisoned contract is refused, and without ToolSearch the agent cannot go find another server. The gap is that `node -e` can run anything, so the design raises the cost of an injection but does not contain one. The README recommends the MCP path when available and says not to run on an untrusted corpus.